**Q: I like to start a long job in Claude Desktop's Code tab and go make dinner, but I worry my laptop will doze off halfway through. Is there anything built in for that?**

Yes. Claude Desktop v1.46388.1 (2026-09-04) added keep-awake, so the computer no longer idle-sleeps while Claude is working in the Code tab. The release added these controls:

- "Keep computer awake while Claude works", a setting under Settings > Claude Code.
- "Keep awake on battery power", an option in the same place, which is the one to check if your laptop is unplugged.
- "Keep computer awake for this session", an item in the session menu.

It also added a one-time notice that appears after a long task.